**Q: I study a process that unfolds over time, and I always plot it against hours or days. Does Anthropic's Bio-Research plugin have any prompt for thinking about dynamics differently?**

Yes. The scientific-problem-selection skill in Anthropic's Bio-Research plugin includes a set of "intuition pumps," which are systematic prompts for generating research ideas. Intuition Pump #5, "Pick a New Axis," starts from the observation that scientists almost always use time as the x-axis for dynamic processes, and it asks what other coordinate could be used. Its example is to replace time with "infection progression" markers, which enables monitoring of asynchronous cells. The question it poses to the researcher is: "What non-temporal coordinate could reveal new biology in your system?"